The sandbox runtime (`@anthropic-ai/sandbox-runtime`, a beta research preview used to isolate Claude Code) starts even when `~/.srt-settings.json` does not exist and you pass no `--settings` flag. In that case it blocks network access and confines writes to built-in runtime paths such as `/tmp/claude`, `~/.npm/_logs`, and `~/.claude/debug`. A clean start therefore does not prove that your settings were loaded.